`createSubTransactionRollupRules` is the GraphQL mutation that creates rollup rules in TRES Finance, where a rollup rule consolidates repetitive sub-transactions into one entry per interval. The tres-rollup-rules skill of the TRES Finance plugin for Claude Code has Claude run it through the TRES Finance MCP connector's `execute` tool. Its `$rules` variable has type `[RollupRuleCreationRequest]!`, so it accepts a batch, and it returns per-rule `results`, each with a `rollupRuleId` and any `validationIssues`.

```graphql
mutation CreateRollupRules($rules: [RollupRuleCreationRequest]!) {
  createSubTransactionRollupRules(rules: $rules) {
    results {
      rollupRuleId
      validationIssues { blocking type message }
    }
  }
}
```